`type: "group"` marks a group collaborator in the response of List project collaborators, the Claude Compliance API endpoint at `GET /v1/compliance/apps/projects/{project_id}/collaborators`. An entry of this type is an RBAC (role-based access control) group that has been granted a role on the project. The string field `group_id` identifies the group with a tagged ID, and the entry also carries `granted_at` and `role`.